In Claude Managed Agents, a coordinator may spawn certain agents as session threads, with each one resolved to a specific version. A Terraform configuration can read that set as a list whose entries carry nested `advisor` and `agent` attributes. The list is `multiagent.coordinator.agents`, found on the `anthropic_beta_agent` data source in the Anthropic provider.

```hcl
output "first_spawnable_agent" {
  value = data.anthropic_beta_agent.lookup.multiagent.coordinator.agents[0].agent
}
```